`startDirectory` is a field that entries of the Claude Desktop `sshConfigs` setting gained in v20.12914.0 (2026-12-31). It names the folder on the SSH host where new Code sessions start. The value begins with `/` or with `~/`. Versions of Claude Desktop older than that release ignore the field, so it has no effect for users who have not updated.